A developer has screenshots of an app and a few written questions about them, and wants written answers. That job takes text and images in and sends text out, which matches the input and output types of a legacy Claude model that is still available. Images belong to the input side only, since the output is text. The model is Claude Fable 5, selected on the Claude API as `claude-fable-5`.